**Q: What's the command to get Claude Academy into Claude Code, and how do I check that it worked?**

Add the Claude Academy connector as a Model Context Protocol (MCP) server over the HTTP transport:

```
claude mcp add --transport http claude-academy https://academy.claude.com/mcp
```

Here `claude-academy` is the server's name and the URL is its endpoint. No account, sign-in, or token is involved. To verify, run `/mcp` inside Claude Code, which shows the server as connected. You can then ask something like "What does the Claude Code 101 course cover? Show me its lesson list," and Claude reads the course from Academy, Anthropic's free learning site.